A 3D-print shop wants an assistant that checks filament stock, judges whether the amount covers an order, then looks at the printer queue. When the operator follows up with "what about in PETG?", it should build on its earlier reasoning.

Thinking with tool use on the Claude API supports both parts: an agent can reason between tool calls and keep that reasoning from one turn to the next. With adaptive thinking, Claude reasons after a tool result when the result calls for it, on every model that has adaptive thinking. On Claude Opus 5.6 and Claude Sonnet 5.6, among others, reasoning between calls always appears in thinking blocks.

Within a turn, the code returns each assistant message whole, with its `thinking` and `redacted_thinking` blocks in order, or lets the tool runner do so. Across turns, which earlier blocks are kept depends on the model.